During a maintenance window, a bakery chain's IT contractor shut down the self-hosted Managed Agents server that runs its ingredient-reordering agents. Next morning, the session-review page carries a **Failed** label, although no settings were touched.

Risk detection, the feature behind that page, reviews agent sessions in checks, and a check fails if the server shuts down while it runs. A shutdown at the wrong moment is enough to explain the label. The contractor can click **Run check** or wait for the next check.

The label's tooltip deserves a look first. If it says that the server's setup stopped the check, the reason is in the server log, which Docker Compose prints with this command:

```bash
docker compose logs migrate cma-server
```